# What a finance team asks about refused requests in linked billing

Linked billing, in beta on the Claude API, lets a company's app charge Claude requests to its customers' own Claude organizations. These answers are for the people who manage the company's account with Anthropic.

**A customer saw a 503 `overloaded_error`. Were they charged?**
No. The Claude API couldn't confirm whether it can bill that customer, so it neither served the request nor billed it. Engineering retries with backoff and waits at least as long as the `retry-after` header when the response carries one.

**Can a request that we pay for get that 503 too?**
It can. A request that bills no customer receives it if the Claude API can't read our organization's billing settings.

**Customer-billed traffic stopped with 429 `enforced_spend_limit_reached`. Should account managers ask customers to raise their caps?**
That would change nothing. Customers set a spend cap for our app, but this error is about a different limit: the monthly spend cap of our own organization's usage tier. We either request a higher monthly spend cap or wait until the next month begins in UTC.

**Could engineering retry, or let us absorb the cost meanwhile?**
Neither works. Unlike the 503, this 429 isn't cleared by sending the request again, even when it is changed to one that we pay for.

**We're considering running the app from an organization that Anthropic doesn't bill directly. Does that matter?**
It rules out billing customers from that organization. Anthropic can't bill customers on behalf of an organization that it doesn't bill directly, and the request returns `403 permission_error` without an error code. Customers have to be billed from an organization that pays Anthropic directly.